For zero data retention (ZDR), fine-grained tool streaming is classed as eligible. The feature, which is stable, streams a tool's input from the Claude API as it is generated, skipping server-side buffering and JSON validation. Its ZDR eligibility comes with a qualification: restrictions apply to Covered Models.